Getting details on a property from its address, exploring real estate in a given city or neighborhood, seeing an estimate of what a home is worth, and understanding trends in a local market can all be done through a single plugin for Claude. The value estimates it offers are Zestimates, which is Zillow's term for them. According to its page in the Claude marketplace, the Zillow plugin covers all four of these uses.